**Briefing: actions that do not weaken the review crew's result**

*Subject:* the pull request review crew quickstart (`pr-review-crew` in anthropics/claude-quickstarts), which in enforce mode decides how many people must approve a pull request and reports it on the check `review-crew / people`.

Several ordinary actions change a pull request without reducing the approval count or clearing a failure.

**Dismissing a finding.** A `/crew dismiss` comment is recorded at once: the dismiss job lists the finding in the crew's comment with the person and the reason. Starting with the next run, which follows a push or a retarget, the finding drops out of the offered fixes and the exit code, while remaining in the comment as dismissed. The number of people who must approve is never lowered by it.

**Editing the title or description.** The crew reruns after an edit in two cases only, a changed base or a head with no review yet. A failed crew job stays failed, because the edit's run fails whenever the last review of that head failed.

**Passing against another branch.** A stacked pull request, one into a branch other than the default, has its count on `review-crew / people (stacked)`. That pass cannot satisfy the default branch's required check. The crew sets `review-crew / people` on a stacked layer only when GitHub itself keeps the stack and its base is the default branch, since that branch's required checks then apply to every layer.

**Retargeting.** After a change of base, for example to the default branch once the pull request below merges, the check waits for a whole review and a count for the new base. That count never falls below an earlier one. The crew's own stacked pull requests are skipped unless they go into the default branch.